Long-running agents can keep their active context focused by moving what they learn into files and reading those files back later. Claude can do this on Microsoft Foundry, and equally on Google Cloud, whether the offering is Claude Models on Google Cloud (Anthropic managed) or Claude Models on Google Cloud (Google managed). All three platforms provide it through the memory tool, which is Available on the Messages API for all models.